To make a classifier, an extractor, a splitter or a workflow for documents, Claude marketplace users can find a tool named for each: `create_classifier`, `create_extractor`, `create_splitter` and `create_workflow`. Classifying a document corresponds to the tool name `classify_document`, and deploying a workflow version corresponds to `deploy_workflow_version`. All six appear among the tools of the Extend plugin for Claude.